The `org:admin` scope is what lets an access token authenticate to the Admin API, the part of Claude Platform that manages an organization's members, workspaces, invites and API keys. Such a token is sent in the `authorization: Bearer` header. A user must have the admin role to obtain one. It is also the sole credential accepted by the service-account, federation-issuer and federation-rule endpoints and, by default, for sensitive actions in a Claude Console organization.